Tool descriptions or schemas built from templates or live state can shift between Claude API requests even though no tool was added, removed or renamed. A version number, today's date, a token that was refreshed or a live listing is enough. Models that run the preserved-thinking prefix check, Claude Fable 5.1 among them, then cannot verify `thinking` blocks produced under the earlier text. Saving the tool definitions exactly as first sent and resending them for the whole conversation prevents it. This break is reported with kind `tools_changed` and the pattern `tool_schema_changed`.